Telling Claude Code which provider ID is the Fable model

A research engineer runs his hardest, longest-running coding tasks through his company's Amazon Bedrock account. He wants the short name for Fable to reach one specific ID on that provider, and he wants Claude Code to treat that ID as a Fable model.

One environment variable, `ANTHROPIC_DEFAULT_FABLE_MODEL`, handles both. First, it sets the model that the `fable` alias uses, an alias being a short name that stands in for a full model version. Second, on third-party providers it names the model ID that Claude Code recognizes as a Fable model for automatic model fallback, the behavior in which Claude Code switches a session to another model.

He sets it to a full model name or his provider's equivalent identifier, which on Amazon Bedrock is an inference profile ID or ARN. Claude Code reads environment variables at startup, so he sets it before launching `claude`.